Whether alt text is faithful, typography is readable, contrast holds up, captions give support and an image survives mobile cropping are all questions for a review of static Instagram images and carousels, along with visual accessibility in general. Within Instagram Posts Skills - Automations.app, a plugin of 12 skills in the Claude marketplace, the skill listed for that review is instagram-feed-accessibility.